A founder building a tutoring service wants an agent that writes feedback on essays and remembers each course's conventions. She wonders what the first version will contain. The launch-your-agent skill for Claude Code (anthropics/launch-your-agent) starts from one agent on Claude Managed Agents: Opus-class by default, or Sonnet when speed or cost matters more for the use case, with the full toolset, a cloud environment and drafts-only output. Work begins with an Outcome kickoff, the event `user.define_outcome` with max_iterations 3, where an Outcome is the primitive that states the definition of done. Any primitive, whether a connector, memory, custom tool or skill, or schedule, goes in the first version (v0) if the core job needs it and it can be wired now. If both conditions hold for her memory need, it ships in v0. Everything else becomes numbered v1/v2 increments.